A video-editing product has its assistant hand slow rendering work to the product's own servers, and the chat box is greyed out until the result comes back. Editors want to keep giving directions during the wait. In Claude Managed Agents, a session waiting on the client (`stop_reason: requires_action`) ordinarily accepts only settle events, which resolve work already in progress: `user.tool_confirmation`, `user.tool_result`, `user.custom_tool_result` and `user.interrupt`. Async tools relax that rule. With async tools, a session waiting on the client usually accepts a `user.message` as well as settle events. If the product uses async tools, the chat box can stay open. Acceptance is usual and not guaranteed, so the app should keep the editor's text in case a message isn't accepted.